Where should someone begin once a draft prompt, success criteria and tests are ready? Anthropic points to a single starting place for Claude prompting techniques, one that it describes as the living reference. The same place is the recommended first stop for a developer tuning a prompt for one of Claude's latest models, since it includes model-specific guidance. That reference is the page named "Prompting best practices" in the Claude Platform documentation.